**Questions and answers: can a line be priced without a confirmed model in rfq-to-quote?**

The `rfq-to-quote` skill belongs to the Claude for Manufacturing plugin. Step 7 builds an internal estimating model of the customer's part, and Gate 3 (step 8) is the pause where an estimator reviews it.

*Does the quote fail when Fusion, the CAD tool, is not connected?*
No. The chain completes, and the internal sheet records *"Fusion not connected — no model built."* Lacking Fusion never stops the chain at step 7, although the stop at Gate 3 remains.

*What are hours based on if step 7 is skipped in that case?*
No geometry estimate exists, so the hours ladder begins at the rung that is available. Recorded actuals are used if they exist, and first principles otherwise. The basis is labelled.

*Does a repeat part go straight to a price?*
It does not. A repeat part, like any line with a current-revision routing, stops at Gate 3 even though it has no model. The estimator is shown the operation list the line would be priced from and the tolerance reading, and pricing waits for the yes.

*Where is that yes stored?*
It goes in `gates_passed` on the intake form, since the line has no geometry estimate to hold it.

*Can the estimator quote on a model that was built but not confirmed?*
Yes, through an explicit override in which the estimator says to quote on the unconfirmed model. The quote then goes ahead, the internal sheet records the override and who gave it, and each resulting hour carries a label saying that it rests on an unconfirmed model.